**Finding out whether Claude mixes up the parts of your prompt**

To learn whether Claude confuses parts of a prompt, for instance by summarizing the wrong document, collect two replies that differ in one respect. The first comes from the unlabeled prompt, which needs two parts or more, and you save it. For the second, put a descriptive angle-bracket label around every part, change nothing else, fill in identical text and resend. Reading the replies side by side gives a first check, though not a final one since Claude's replies vary, of whether XML tags help your Claude Platform prompt.